**Adding emergency service locations in a batch with Zoom Phone**

When emergency service locations need to go into Zoom Phone as a batch, the request does not use `/phone/locations`. That path's POST adds a single location (`addLocation`). The batch call lives at a separate path, as recorded in the Zoom plugin's Phone API reference in anthropics/knowledge-work-plugins:

```
POST /phone/locations         addLocation
POST /phone/batch_locations   batchAddLocations
```

The operation for the batch case is therefore POST `/phone/batch_locations`, with the operation ID `batchAddLocations`.